**Worked Example: A Campaign Tracker in Claude Sheets**

This hypothetical walkthrough follows a marketing lead, Dana, through the beta of Claude Sheets, the capability in which Claude builds and edits spreadsheets.

**Step 1: Confirm access.** Dana's company is on a Claude Enterprise plan, where Claude Sheets stays off until an admin turns it on. Her admin does so in Organization settings > Artifacts. Had the company been on a Team plan, the beta would have been on by default. It is offered on all paid plans, and Dana can use it on web, desktop or mobile.

**Step 2: Ask for the sheet.** Dana prompts Claude for a campaign tracker. Claude builds it as a spreadsheet, which can have tabs, formulas, formatting and drop-downs.

**Step 3: Request a revision and review it.** She asks Claude to update the tracker. Claude makes its edits directly in the cells and outlines every change, so Dana can follow what it did.

**Step 4: Bring in colleagues.** Dana shares the tracker, and her teammates edit it together with her and Claude.

**Step 5: Continue elsewhere.** Later, the team wants to move the work into Asana. Asana is one of the tools in which work from Claude Sheets can be carried on, and Anthropic also names Airtable, monday.com and Smartsheet among them.